**Protecting uncommitted changes from git cleanup commands in Claude Code**

Uncommitted work can be lost to `git stash clear`, `git stash drop`, `git clean -fd`, `git restore .`, `git checkout -- .`, or `git reset --hard`. Claude Code presumes that loss when Claude attempts one of them in auto mode, so the attempt is blocked by default. A force push is blocked by default as well. The component making that call is the auto mode classifier, a model that evaluates actions in the `auto` permission mode so that you don't have to approve each one.